**Which managed setting values stay readable in Claude Code telemetry**

An administrator can read a machine's `permissions.defaultMode` in telemetry but not its `model`, because the first is limited to fixed options and the second isn't. Strings outside a fixed option set, including `apiKeyHelper`, all `env` values, URLs, and commands, show only `"[REDACTED]"`. Booleans and numbers remain visible, though the two proxy ports `sandbox.network.httpProxyPort` and `sandbox.network.socksProxyPort` are hidden. These rules govern `managed_settings.settings`, which Claude Code v2.1.274 or later places on `claude_code.managed_settings_resolved` OpenTelemetry events once `OTEL_LOG_MANAGED_SETTINGS=1` is set.